**Code intelligence for C# in Claude Code: the csharp-lsp plugin**

Anthropic keeps its own plugins for Claude in the GitHub repository anthropics/claude-plugins-official, which also holds the `claude-plugins-official` marketplace for Claude Code. The repository's `/plugins` folder is reserved for internal plugins that Anthropic develops and maintains, while a separate `/external_plugins` folder holds third-party plugins and Anthropic's channel plugins. The csharp-lsp plugin sits in the first of these, under `/plugins`.

Its README describes csharp-lsp as a "C# language server for Claude Code, providing code intelligence and diagnostics." Those two capabilities, code intelligence and diagnostics, are the whole of its stated purpose. The plugin lists exactly one supported file extension, `.cs`.

The language server that the plugin's installation steps put on a machine is named csharp-ls, a name distinct from the plugin's own, csharp-lsp. For more information on that server, the README links to the csharp-ls project on GitHub, the repository razzmatazz/csharp-language-server, found at https://github.com/razzmatazz/csharp-language-server. That repository lies outside the anthropics organization.

Three names are therefore worth keeping apart. The plugin for Claude Code is csharp-lsp, the language server to be installed is csharp-ls, and the GitHub repository for that server is razzmatazz/csharp-language-server.